Claude's computer use tool is meant for desktop work. Claude receives screenshots of the desktop and acts on it with the mouse and keyboard. Anthropic's Python and TypeScript SDKs can run the tool through the computer toolset class, which is in beta. The desktop comes from the developer, along with a driver that operates it, and the SDK runs the loop and any configured checks.